**How an MCP server points a client directly to its metadata**

To learn which authorization server protects an MCP server, a client needs that server's protected resource metadata, the document holding the authorization server URL. The direct route in the Model Context Protocol (MCP) specification, version 2026-07-28, avoids any guessing of paths: the 401 response itself states the address. The client reads it from the `WWW-Authenticate` header, issues a GET to that address, and gets the document back from the MCP server. The header parameter that carries the address is `resource_metadata`.